**`reserialized`: symptoms, suspects, remedy**

`reserialized` (kind `blocks_modified`) is a preserved thinking break on the Claude API, meaning that replayed `thinking` blocks no longer sit behind an identical history.

- Symptom: many `changed at char N` lines across messages and block types in the request diff from `prefix_diff.py`.
- Cause: a lossy round trip through the app's own message model that altered interior whitespace or number formatting, coerced keys or trimmed text.
- Suspects: `from_dict`/`to_dict`, JSON re-encoding of history, `.strip()` on content.
- Remedy: persist the wire JSON and replay it.